**Both sides are under 1,568 px, so why are Claude's boxes misaligned?**

*My A4 scans at 130 DPI are 1075×1520. That's below the max edge, so I'm sure Claude leaves them alone. Boxes are still shifted, though. Standard-tier model.*

Claude does resize them. Staying under the edge limit isn't sufficient, because the visual token limit can force a resize by itself, and missing this causes misaligned coordinates more often than anything else. Token cost is `⌈width / 28⌉ × ⌈height / 28⌉`, so your scan costs `39 × 55 = 2145` visual tokens. The standard resolution tier allows 1,568, so Claude reduces the page to 924×1307 and reports positions in that image. Upload at 924×1307 yourself, or rescale the returned coordinates from those dimensions.